The Gmail inbox traps guide in Anthropic's Small Business plugin reports on one inbox that received 201 inbound threads in fourteen days. Human correspondence among them was zero in that window, since what was not storefront or processor mail was other automated noise. The real inquiries were all sitting under the `Leads` label rather than loose in the inbox.